Combining events in one request can fail while a Claude Managed Agents session with async tools (beta) is at `requires_action`. An interrupt should travel in a separate request, and an outcome should be defined only after the calls have been answered. The rule behind this is a 400 rejection: at `requires_action`, a `user.message` event is refused when `user.interrupt` or `user.define_outcome` is sent alongside it.